`iss` on a Claude Platform OAuth (beta) callback has the value `https://identity.anthropic.com/users`, a different host from the `auth.claude.com` endpoints. It arrives after a person approves the request, when the browser is redirected to the app's `redirect_uri` with three query parameters:

```
code   the authorization code to exchange at the token endpoint
state  the value the app sent
iss    https://identity.anthropic.com/users
```

Confirm that `iss` is present and matches, and that `state` equals what the app sent.